**Q: For the Azure key tag, I have our Anthropic org ID starting with `org_`. Paste it in as is?**

No, drop the prefix. For customer-managed encryption keys (CMEK) with Azure Key Vault, the Anthropic organization ID is the UUID alone, without `org_`, and it goes into the key's organization tag in lowercase:

```text
anthropic-org-<ORGANIZATION_UUID>=true
```

You can copy the ID from either of two places. In the Claude Console, it is on the Organization page at platform.claude.com/settings/organization. In claude.ai, go to **Organization settings** and open **Organization and access**. The person who creates the key in Azure needs this value, so pass it along if that person is someone other than you.